**Bundled skills in Claude Code**

Bundled skills are skills that Claude Code includes, such as `/doctor`, `/code-review`, `/batch`, `/debug`, `/loop` and `/claude-api`. You invoke one by typing `/` followed by the skill name, and Claude invokes some of them automatically when they are relevant. They are prompt-based: each gives Claude detailed instructions and lets it orchestrate the work using its tools. Most built-in commands work differently and execute fixed logic directly.